**I left `view_range` unimplemented in my memory handler because I figured Claude reads each file once, whole. Risky?**

It is a real gap once files get long. The description of the memory tool that Claude is given states that `view` truncates the text view of any file longer than 16,000 characters. Your handler should therefore be prepared for follow-up `view` calls that ask for a specific line range of a long file, for example:

```json
{
  "command": "view",
  "path": "/memories/project_log.txt",
  "view_range": [200, -1]
}
```

Implement both forms: `[start_line, end_line]` returns that span of lines, and `[start_line, -1]` returns everything from the starting line to the file's end.